**What Claude Tag posts for a metric request**

Claude Tag, when connected to a data warehouse and asked for a metric in a channel thread, runs the warehouse query and then posts two artifacts in that thread: the chart and the query that produced it. An artifact here is a piece of output that Claude Tag posts to the thread. Because the query accompanies the chart, the people who own the metric can read how the number was counted.